Two changes to a Claude API workload both cut the wait on the chosen metric, and both are marked "kept". One leaves eval quality and cost per task where they were, while the other raises the cost. That difference is written down, since every kept change gets a note on whether quality or money was the price. A loss in quality would be recorded the same way as the added cost. In a measured latency search, the second change is called a trade.